Supported on Claude Platform on AWS and on Amazon Bedrock (bedrock-runtime), yet unlisted for Amazon Bedrock and for Microsoft Foundry (hosted on Azure): two models fit that description for async tools, the Messages API feature that keeps a conversation moving while a slow tool runs. Each also has support on the Claude API, Microsoft Foundry (hosted on Anthropic), and both Claude Models on Google Cloud offerings. Their bedrock-runtime support needs InvokeModel rather than Converse and doesn't extend to AWS GovCloud. The two are Claude Opus 5.6 and Claude Fable 5.2.